**Q: What's the actual bar for leaving Claude Opus 5.6 for Claude Fable 5.2? A few misses at my current settings?**

A few misses at a lower effort setting don't meet the bar. The condition is that your evals still fall short with Claude Opus 5.6 running at `xhigh` or `max` effort, on demanding reasoning or long-horizon agentic work. Effort is the parameter that trades intelligence for speed and cost, so raise it and rerun the evals before changing models.

When results remain short at those levels, move to Claude Fable 5.2 (`claude-fable-5-2`), which is built for those two kinds of work. Check the migration guides for its breaking changes before moving code. Organizations with a zero data retention (ZDR) arrangement should also check its data retention requirements.